**Which calls does the refusal-fallback middleware cover?**

*We use the Anthropic SDK in Python, Go, Java and PHP, and we've registered the built-in middleware that resends declined requests to a fallback model. Which client path do our requests need to use?*

Send them through the beta Messages path. The refusal-fallback middleware acts when Claude declines a request made on that path, which the response signals with `stop_reason: "refusal"`. The general form, used in Python, is `client.beta.messages`. Four SDKs spell it their own way:

| SDK | Path |
| --- | --- |
| C# | `client.Beta.Messages` |
| Go | `client.Beta.Messages` |
| Java | `client.beta().messages()` |
| PHP | `$client->beta->messages` |

When a request on one of these paths is declined, the registered middleware automatically sends it again to a fallback model. Streaming requests carry a caveat, since a refusal can be returned without a resend.